**Q: New to Claude Managed Agents. I created a vault with the Go SDK, but it's empty. How do I actually put a login into it?**

A vault stores credentials for MCP servers, and each credential is added with `client.Beta.Vaults.Credentials.New` in the beta namespace. The vault ID is the positional argument right after the context. The params carry a label and the auth details:

```go
credential, err := client.Beta.Vaults.Credentials.New(ctx, vault.ID, anthropic.BetaVaultCredentialNewParams{
    DisplayName: anthropic.String("Alice's Slack"),
    Auth: anthropic.BetaVaultCredentialNewParamsAuthUnion{
        OfMCPOAuth: oauthParams, // *anthropic.BetaManagedAgentsMCPOAuthCreateParams
    },
})
if err != nil {
    panic(err)
}
```

The credential's `DisplayName` is wrapped in `anthropic.String`, unlike the vault's own `DisplayName`, which is a plain string. `Auth` is a union type, and setting its `OfMCPOAuth` field makes this an OAuth credential for an MCP server. Keep `credential.ID` for later updates.